Suppose you want GitHub connected for Claude Tag but you don't own the GitHub organization. You can't finish the link yourself, since whoever completes it must be a GitHub organization owner and also hold the Owner role in your Claude organization. A ready-made request is available to send to a GitHub owner: the **Copy message** button copies it, in the dialog opened by the **Not the GitHub owner? Send instructions** link under **Organization settings > Git providers**, **GitHub** section.